# Design note: MCP access and first-turn latency for an issue-triage agent

**Context.** The agent runs on the Claude Agent SDK for TypeScript. It uses a `github` MCP (Model Context Protocol) server, an in-process SDK server that holds our own tools, and a server that an `mcp_tool` hook calls.

**Learning the tool set.** We have three ways to see what a server provides: its documentation, a request to Claude to list the server's tools, and the `tools` array in the `system` init message, where MCP entries begin with `mcp__`. We will build our allow list from the init message.

**Granting access.** We will use `allowedTools` with `mcp__github__*`. Permission modes were rejected. `permissionMode: "acceptEdits"` covers only file edits and filesystem Bash commands, so MCP tools would remain unapproved. `permissionMode: "bypassPermissions"` approves MCP tools but also turns off most other safety prompts. A wildcard opens exactly the server we want.

**Named servers.** A server becomes *named* when one of its tools appears in `allowedTools`, so `github` qualifies. The hook's server qualifies as well, because our hook sits on a tool-use event. An `mcp_tool` hook has the same effect on prompt-submission, permission, subagent, task, elicitation and worktree events. Naming affects the first-turn wait from Claude Code v2.1.284 onward.

**Latency floor.** Setting `CLAUDE_CODE_MCP_STARTUP_WAIT_MS` to `0` (Claude Code v2.1.274 or later) skips the first-turn wait for connecting stdio, HTTP and SSE servers, with three exceptions that no value removes:

- Named servers still connecting keep a wait of at least up to 2 seconds, and values below `2000` do not shorten it.
- The in-process server may take up to `MCP_TIMEOUT` per connect attempt.
- A server providing a `permissionPromptToolName` tool, should we add one, may take up to `MCP_TIMEOUT`.